Every pull request on Daniel's team gets an automated Claude Code review that depends on an in-house plugin. He worries that the plugin could fail to load one day and nobody would notice, so he wants the pipeline to turn red in that case.

The `system/init` event in the `stream-json` output of `claude -p`, Claude Code's non-interactive mode, has two plugin fields for this:

* `plugins` lists the plugins that loaded successfully, each with `name` and `path`.
* `plugin_errors` lists load-time errors, each with `plugin`, `type`, and `message`.

The errors include unsatisfied dependency versions and `--plugin-dir` load failures, such as a missing path or an invalid archive. Claude Code omits the `plugin_errors` key when there are no errors, so Daniel's CI check must treat an absent key as clean and fail the job when entries are present.